**The thread's `bash` shell: shared, restartable, not durable**

`bash` in a cloud environment gives each thread one shell when a Claude Managed Agents session has async tools, and every script the agent runs on that thread shares it. A call can therefore wait for the running one to end. The working directory and environment variables can carry over between calls, even across scripts, but the shell can restart at any time, so do not rely on them. A process left in the background does not keep the session `running`, can outlive an interrupt, and can stop once the sandbox gets no calls for a few minutes.